"We already validated the test set, so it has to be the prompt." That is the position of a lead developer at a sewing machine shop, whose Claude-powered product advisor keeps missing on questions about bobbin compatibility while other topics improve.

The validation did happen. Hill-climbing on an eval, which means repeatedly changing a Claude app and re-scoring it on fixed cases, has a prerequisite check that the eval is trustworthy. That check proves trustworthiness at the start of the run only. A grader problem confined to one feature can still surface later, such as a rubric (grading criteria) that is subtly wrong for bobbins or a canonical reference answer that has gone stale.

The early check therefore does not clear the grader for the whole run. Once the bobbin failures have resisted three rounds of content that looks correct, the team re-reads that rubric before writing a fourth.